A developer at a payroll software company saved last week's signed summary of the organization's Access Transparency records and wants evidence that nothing it covered has since been rewritten. A consistency proof from the transparency log supplies that evidence. The log, in beta on Claude Platform for eligible customers with Access Transparency enabled, is an append-only record of those events. A checkpoint is its signed statement committing to every entry so far.

The Compliance API endpoint is:

`GET /v1/compliance/transparency_log/consistency?from={size}`

The developer sets `from`, a required integer, to the tree size of the saved checkpoint. An optional string parameter, `organization_id`, is also accepted. What comes back is a proof that the newest signed checkpoint extends the saved one.